A survey-analysis tool's developer removed several agent sessions without archiving them, and suspects some 10 GiB disks were left behind on Google Kubernetes Engine (GKE). Which ones?

The self-hosted Claude Managed Agents dispatcher, which cleans up session volumes, logs every 5 minutes about sessions that look deleted but still hold a volume. This command can show those lines, with each ID after `session_id`:

```bash
kubectl -n cma logs deployment/cma-dispatcher --since=6m \
 | grep "could not check the claim's session" | grep "403 Forbidden"
```

If an expected session is absent, retry after 5 minutes. If it's absent again, query by ID:

```bash
kubectl -n cma get sandboxes -l anthropic.com/session-id=<session-id>
```

An empty result means the volume is gone. A listed sandbox means cleanup continues: confirm that the session is deleted before removing anything. Outside GKE, write `sandboxclaims` instead of `sandboxes`.